**Comparison: ClassDojo's Three Reasons for Choosing Claude**

ClassDojo, an education company whose app connects teachers, kids and families, evaluated multiple AI models before selecting Claude. Anthropic's case study reports that three factors decided the choice: tone, accuracy and safety. The assessments below are those of two ClassDojo leaders, Brendan Kereiakes (Product Lead for Core, Growth & Teacher AI) and Tom Pryor (Head of Product). The case study refers to Claude without naming a model version.

| Factor | Who described it | The concern | What ClassDojo reported about Claude |
|---|---|---|---|
| Tone | Kereiakes | Many AI models struggle with humor, emotion and conversation. | Responses were consistently warm, thoughtful and aligned with how teachers and families naturally communicate. |
| Accuracy | Pryor | Hallucinations and factually wrong output are unacceptable, especially in math. | Materials aligned with teaching standards, and assessments were accurate enough for teachers to actually use. |
| Safety | Kereiakes | ClassDojo is responsible for protecting children's data and maintaining trust. | Claude handled inappropriate prompts gracefully, maintained context better and stayed within age-appropriate guardrails. |

Each factor answers a different need. Tone concerns usability: Kereiakes pointed out that "teachers aren't professional prompt engineers—they need tools that work intuitively." Accuracy concerns the content itself, and Pryor described math as an area "where precision is non-negotiable." Safety, which Kereiakes called paramount, concerns the children on the platform, and he said Claude kept within age-appropriate guardrails "without constant supervision."